RFC 9162, available at https://www.rfc-editor.org/rfc/rfc9162, is where the algorithms of Anthropic's Access Transparency transparency log (beta, Compliance API) come from. It supplies three of them. The Merkle tree algorithm yields the hash through which a signed checkpoint commits to all entries so far. The inclusion proof algorithm ties one event's leaf to the signed root hash. The consistency proof algorithm shows that a later checkpoint still extends an earlier one, such as a checkpoint that an organization archived in its own storage.